Getting Claude into a Slack incident channel takes two actions: running `/invite @Claude` there, and having an Owner attach the read-only connections that the team checked earlier. The feature behind this, which lets @Claude join channels as a member on Claude Team and Enterprise plans, is Claude Tag. Anyone unsure which tasks require the Claude org Owner can read `TAG-SETUP.md` in Anthropic's On-Call Kit, which separates them from self-service tasks and supplies a request message ready to paste, with a suggested spend limit for the pilot.